**We have `allowRead` paths in both user and repo settings. Does Claude Code combine them, and why would the repo's ones stop applying?**

Normally Claude Code merges `sandbox.filesystem.allowRead` entries, the paths re-opened for sandboxed reads, across all the settings files a session loads. Check two settings that change this.

The first is `sandbox.filesystem.allowManagedReadPathsOnly`, a managed-only key. Once it is set, the merge stops and only managed `allowRead` entries count.

The second is `permissions.blockReadsOutsideWorkingDirectories`. While that setting covers sandboxed commands, Claude Code leaves out the `allowRead` entries that come from repository settings.

Those aren't the only possible causes: a read deny or certain keys in managed settings or `--settings`, or a read-blocking `ask` entry in user settings, can also exclude repository entries.